The results of `/big-bets`, the Claude Code command that ranks high-value jobs, appear in the run's cloud session when the run finishes. To have Claude do one of the jobs, reply in that session with the job's number. A second route exists if artifacts are available to you: open the linked artifact, click **Start** on a job, and send the message it prepares. `/big-bets` is in public beta on some plans and is unavailable in organizations with the HIPAA configuration.